**Getting the digest to repeat by itself**

A fundraising officer at a food bank knows her own habits: anything she has to remember to start by hand gets dropped by the third week. If she builds a summary of her week, she wants it to arrive without her prompting. She is also unsure which features her employer has switched on.

Anthropic's webinar "Building your first workflow with Cowork" takes up both concerns under the topic "Making it stick." The session builds a personal weekly digest of priorities, calendar and updates, and this topic shows how to turn that digest into a scheduled task in Cowork, so that it runs automatically every week. The same topic shows where to find what is enabled for the user's organization. Anthropic's Customer Success Team offers the 45-minute webinar on multiple dates, for brand new users.